A logistics dashboard splits Claude's written analyses by heading and places each part in its own panel. A renamed or reordered heading leaves a panel empty.

This calls for the strict form of the template pattern in an Agent Skill (instructions in `SKILL.md` that Claude reads when relevant). The strict form is for firm requirements such as API responses or data formats. It opens with firm wording and then spells out the whole structure:

````markdown
## Report structure

ALWAYS use this exact template structure:

```markdown
# [Analysis Title]

## Executive summary
[One-paragraph overview of key findings]

## Key findings
- Finding 1 with supporting data
- Finding 2 with supporting data
- Finding 3 with supporting data

## Recommendations
1. Specific actionable recommendation
2. Specific actionable recommendation
```
````

The words "ALWAYS" and "exact" mark the format as fixed, and the template shows the form of each part: one paragraph, a bulleted list, then a numbered list.